The Intuit QuickBooks Plugin for Claude includes a group of bank feed tools, each prefixed `bank_feed_`. Among them are `bank_feed_categorize`, `bank_feed_get_match_candidates`, `bank_feed_list_connections`, `bank_feed_list_transactions`, `bank_feed_review`, `bank_feed_sync`, `bank_feed_transaction_import_start` and `bank_feed_undo`. Four more tools in the group deal with rules: `bank_feed_create_rule`, `bank_feed_list_rules`, `bank_feed_update_rule` and `bank_feed_delete_rule`.